A university department's research computing specialist keeps her log server on the campus-only network. Staff have begun running Cowork sessions in the cloud, and she wants that activity recorded as well. With Cowork monitoring, available for Team and Enterprise plans, events from cloud sessions come from Anthropic's servers, so her OpenTelemetry collector must be reachable from the public internet to receive them.

Opening it up calls for protection. She configures the collector to require authentication and creates a credential that can only send events. She then enters the credential as a header in the **OTLP headers** field in **Organization settings > Data and privacy**, in this form:

```
Authorization=Bearer your-token
```

The URL in **OTLP endpoint** must also meet the cloud requirements, which include starting with `https://` and containing no username or password, so the credential belongs in the header.